# Code review: starting a background call in a Python loop for Claude's async tools

This change adds the function that handles Claude's calls to `run_tests`, a slow tool, in a loop over the Claude Messages API. It relies on async tools, which let slow work run in the background on models that support them. The function `run_tests(package)` is defined elsewhere and returns a text summary.

```python
from concurrent import futures

executor = futures.ThreadPoolExecutor()
running = {}

def start_tests(tool_use_id, tool_input):
    package = tool_input.get("package")
    running[tool_use_id] = executor.submit(run_tests, package)
    return {
        "type": "tool_result",
        "tool_use_id": tool_use_id,
        "content": f"Started the tests of {package}.",
    }
```

**Keep:** Submitting to a `ThreadPoolExecutor` and filing the future under `tool_use_id` is a sound way to track running calls.

**Fix 1: the status is missing.** A call that has only been started needs a running result, so add `"status": "running"` and say in the content that the tests are still going.

**Fix 2: bad input reaches the executor.** When `package` is absent or isn't a string, return `"status": "failed"` before submitting anything.

**Fix 3: the package name is lost.** Store it per call, so that it can appear in the result if the call fails or the loop stops it.

```python
packages = {}

def start_tests(tool_use_id, tool_input):
    package = tool_input.get("package")
    if not isinstance(package, str):
        return {
            "type": "tool_result",
            "tool_use_id": tool_use_id,
            "content": "Missing input: package",
            "status": "failed",
        }
    packages[tool_use_id] = package
    running[tool_use_id] = executor.submit(run_tests, package)
    return {
        "type": "tool_result",
        "tool_use_id": tool_use_id,
        "content": f"Started the tests of {package}. They are still running.",
        "status": "running",
    }
```

**Before connecting a real test suite:** Treat what it prints as untrusted. Have `run_tests` escape the angle brackets in that output before returning it, since the text becomes the content of a tool result.